# The Frontend of a Minimal Zoom App

A small, complete Zoom App can be built from two parts: an Express server and an HTML page that uses the Zoom Apps SDK. That is the shape of "Quick Start - Hello World Zoom App", an example in the zoom-apps-sdk skill of the Zoom plugin, a partner-built Claude plugin kept in the anthropics/knowledge-work-plugins repository on GitHub. The backend lives in `server.js`, and the frontend discussed here lives in `public/index.html`.

The page pulls in the SDK with a script tag pointing at `https://appssdk.zoom.us/sdk.js`. It refers to the SDK through a variable named `sdk`, because the quick start warns that writing `let zoomSdk` causes a SyntaxError.

Initialization happens through `sdk.config()`, which receives a version and a list of capabilities:

```javascript
let sdk = window.zoomSdk;

async function init() {
  const configResponse = await sdk.config({
    capabilities: [
      'shareApp',
      'getMeetingContext',
      'getUserContext',
      'openUrl'
    ],
    version: '0.16'
  });

  const context = configResponse.runningContext;
}
```

The `runningContext` field of the response says where the app is running, and the page branches on it. When the value is `'inMeeting'` or `'inWebinar'`, the page calls `sdk.getMeetingContext()` and displays `meetingTopic`, or `meetingID` if there is no topic. It also calls `sdk.getUserContext()` to display `screenName` and `role`, and it adds a Share App button wired to `sdk.shareApp()`. For any other value, none of these calls is made, and the user sees the note "Open this app during a meeting for full features."